**Search results, web search and web fetch on Claude Platform**

Search results are content blocks holding a developer's own search results, with a source and title, so Claude can cite them the same way it cites web search results. The web search tool is a server tool for finding current information on the web. The web fetch tool, also a server tool, gets the full content of web pages and PDF documents at given URLs. Web domain restrictions, lists of allowed or blocked domains, control which sites the two tools reach. With dynamic filtering, Claude writes and runs code that filters results or fetched content before it reaches the context window.